A nightly job at a logistics firm summarizes long agent conversations, and a separate Go service, owned by Hassan, picks them up the next morning. In yesterday's conversation the `cancel_route` tool was taken away. Hassan's service always passes its full tool list to the runner, `cancel_route` included, and he assumes that the earlier removal still protects him.

It does so only in part. His conversation starts from a `compaction` block (a summary that replaces earlier messages) made elsewhere, whose `tool_changes` records the removal. The API applies that removal for the model. The Anthropic Go SDK's tool runner, though, does not refuse the tool locally, because the tool was passed to it. Hassan has to remove it in the runner as well:

```go
runner.RemoveTools(cancelRouteTool)
```

Afterwards a call to that tool gets the "not found" error result. The method requires the `inline-tools-2026-09-15` beta in `Betas`.